**Sample code for driving Chromium with Claude's browser toolset**

To see how a driver connects Claude's browser use tool to a real browser, a developer can read a small example that operates Chromium over the Chrome DevTools Protocol. It comes in both Python and TypeScript and targets the browser toolset class, in beta, of those two SDKs. The example is minimal and not written for production. It lives on GitHub in `anthropics/claude-quickstarts`, under the `browser-toolset` directory.